**Q: I keep seeing mentions of a "screen reader mode" in the Claude Code CLI. What does it actually change?**

Screen reader mode takes Claude Code back to a basic terminal experience. The output becomes plain text that arrives in sequence, one piece after another, with no visual embellishments. To make that text easy to follow, Claude Code adds labels and cues. Your own messages begin with `you:` and Claude's replies begin with `claude:`, for example, and a terminal bell sounds when Claude needs your attention. The mode is available in Claude Code version 2.1.181 or later, and you can try it for a single session by running `claude --ax-screen-reader`.